**Claude Desktop's policy with no Claude Code managed settings present**

Consider a Claude Desktop on third-party (3P) deployment where nobody has configured Claude Code directly. Its Code sessions, which run embedded Claude Code, receive no server-managed settings, no Windows registry policy, no OS configuration profile for Claude Code, and no `managed-settings.json` file. With no competing administrator policy, the policy that Claude Desktop supplies takes effect by itself. There is no second policy to merge with, so the administrator can leave `parentSettingsBehavior` unset.